Kwame administers Claude Enterprise for a publishing house. The head of the editorial group wants feedback from her own editors, but she dislikes one of the stock questions, wants to avoid the week of a print deadline, and cares mainly about work done in chat.

In-app surveys, the short feedback cards that Claude Enterprise shows to members at a natural break in their work, give admins control over each of these points. Admins can change questions or remove them, so Kwame can reword or drop the one she dislikes. They choose who gets a survey, which covers the audience. They choose when it runs, which covers the deadline week. They also choose where it appears, and the places where members can see a card are chat, Cowork and Claude Code.